**Q: When is Anthropic's webinar about Claude costs in Microsoft Foundry, and who is presenting?**

Anthropic listed "Claude in Microsoft Foundry: control the cost, prove the value" for November 12, 2026, from 10:00 to 11:00 AM PT. It is billed as a technical session, and the speakers come from both companies. Amanda Wong works in Applied AI at Anthropic. Microsoft's two speakers are Aurora Santiago-Moore, Director of Worldwide Business Strategy for Azure Digital & Application Innovation, and Alex Vieira, an Applied AI Global Black Belt. The session runs one hour.